**Commercial Customers collection: feature-specific privacy articles**

Within the Anthropic Privacy Center at privacy.claude.com, the Commercial Customers collection (API, Console, Team and Enterprise plans) has articles devoted to particular features. "What personal data will be processed by Computer use?" covers Computer use. "What Personal data is collected when using dictation on the Claude Mobile Apps?" covers dictation on mobile. "Does Claude use my team members' location?" covers location.